A junior associate checking an impact assessment sees a reference to GDPR Art. 22 and asks whether he can skip it, since everyone knows the provision exists.

If the draft came from the aia-generation skill in Anthropic's ai-governance-legal plugin and the citation came from model knowledge, it would likely carry the `[settled]` tag. That tier covers stable, well-known statutory and regulatory references unlikely to have changed. The skill's examples are GDPR Art. 22 as a concept and the existence of Regulation (EU) 2024/1689 as the EU AI Act.

The tag does not let him skip the check. The skill says `[settled]` citations should still be verified before certifying, only at lower priority than the `[verify]` and `[verify-pinpoint]` tiers.